**Design note: where Claude Tag attaches credentials**

Claude Tag runs Claude's Slack channel work in an isolated sandbox, and it adds connector credentials outside that sandbox. Agent Proxy injects them at the network boundary. If a request targets a host that hasn't been allowed, it is blocked rather than sent.

Whether a request carries a credential depends on which of three allow layers lets it through:

| Layer | What it is | Credential attached |
| :- | :- | :- |
| Domain entry | A hostname in a bundle that applies to the channel | No |
| Connector | A credential whose allowed websites match the request | Yes, unless a domain entry takes priority, as one can over a federated connection |
| Environment | The compute configuration's network access setting | No |

An API call, a `curl` fetch and a package install all need one of these layers to allow the host first.

A custom connector's **Credential type** has to match how the service authenticates. For AWS service endpoints, **AWS SigV4** produces signed requests from an access key pair. Google Cloud APIs, and Google Workspace services like Drive and Calendar, use **GCP access token (with Service Account Key)**, which relies on a service-account JSON key. A Google Cloud service behind Identity-Aware Proxy takes **GCP IAP (with Service Account Key)**.

The **MCP Connector** type works from a sign-in: an admin signs in once, and the agent then acts as that account. Its picker is limited to a fixed set of providers and the remote MCP connectors that the organization has added on claude.ai, which can use fixed headers in place of a sign-in. Other OAuth APIs can't be connected with this type.